An escape room franchise has a lead agent that designs rooms and a helper agent that writes clues. Each has its own skill called `puzzle-style`, with different contents, and the sessions work in a Git repository that franchise owners can push to.

Two changes in self-hosted Claude Managed Agents 0.20.0 affect this setup. First, skill names must be unique: a session can't be created when an agent and its subagents hold two different skills with the same `name`. Renaming one, say to `clue-style`, or removing one resolves it.

Second, 0.20.0 began telling agents to follow the skills in a repository's `.claude/skills` directory. A franchise owner with commit rights could add a skill there that the agents are then told to follow. Before upgrading, check who can commit to each repository that sessions use.